An organization that has been sharing its Claude Code sessions with Anthropic may end its participation whenever it chooses, but data it has already handed over remains stored for up to two years. For a prepaid-billing account, the Claude Console also provides no way back in afterward. Those are the exit terms of the Development Partner Program, Anthropic's optional program for contributing to improvements in Claude.